**I uploaded a few plugins of my own under our old third-party setup. Do I have to upload them again in Claude Desktop?**

Usually not. The automatic copy in Claude Desktop on third-party (3P), which brings over data stored on your computer under an earlier third-party configuration, includes the plugins you uploaded. Each one keeps its state: a plugin that was on arrives on, and one you had switched off arrives off.

There is one condition. If your administrator has turned off plugin uploads with the `userPluginUploadsEnabled` setting, the copy doesn't bring your uploaded plugins. Should they be missing after the copy ran, ask your administrator about that setting.